**Glossary: SDK terms for self-hosted Managed Agents workers**

Claude Managed Agents (beta on the Claude API and Claude Platform on AWS, header `managed-agents-2026-04-01`) can run an agent's tools in a `self_hosted` environment. The Python, TypeScript and Go SDKs use the following terms for it.

**`AgentToolContext`.** The execution context for tool calls. It fixes the working directory, holds the path policy that the file tools follow, and can download the session's skills.

**Agent toolset.** The standard implementations of `bash`, `read`, `write`, `edit`, `glob` and `grep`. One function per language returns them when given an `AgentToolContext`: `beta_agent_toolset_20260401(env)` in Python, `betaAgentToolset20260401(ctx)` in TypeScript and `agenttoolset.BetaAgentToolset20260401(env)` in Go.

**Draining.** Polling only until the work queue is empty. The work poller's `drain` option (Go: `Drain`) chooses between stopping at that point and waiting for new work.

**Reclaiming.** Taking back a work item that was claimed but never acknowledged. The poller option `reclaim_older_than_ms` (TypeScript: `reclaimOlderThanMs`; Go: `ReclaimOlderThanMs`) gives the number of milliseconds after which such an item is reclaimed.

**Session tool runner.** The helper that runs tool calls for one session whose work is already claimed. Python calls it `client.beta.sessions.events.tool_runner()`, TypeScript `client.beta.sessions.events.toolRunner()` and Go `client.Beta.Sessions.Events.NewToolRunner()`. The caller passes its tool list as `tools` (Go: `Tools`) and builds that list by setting up an `AgentToolContext` and calling the toolset function on it.

**Work poller.** The helper that polls the environment's queue and hands your code each claimed session: `work.poller()` in Python, `new WorkPoller()` in TypeScript and `environments.NewWorkPoller()` in Go. It suits code that decides for itself how each session is handled.